**If I change which metric is the "headline" in my Claude eval, what else moves with it?**

Four outputs of the `/claude-api build-eval` report tooling track the headline metric: the Summary tab, the lite report, the trajectory file and `--verify`. The choice therefore reaches well beyond one number at the top of a page. If the headline is a format check that never varies, all four follow that flat value.

The headline is determined from the `metrics` list in `.claude/hillclimb/<flow>/_state.json`: it is the first entry with `kind: "binary"`, or the first entry when nothing is binary. After you reorder that list or change a `kind`, work out which metric now wins, because that is the one all four will follow.